**Q: My Python loop reads `block.text` on everything Claude Haiku 4.5 returns, and I've just enabled a thinking budget. How should the loop change?**

Branch on `block.type`. With extended thinking (a per-request reasoning budget), `response.content` holds `"thinking"` blocks, read through `block.thinking`, and `"text"` blocks, read through `block.text`. Here is a complete request:

```python
client = anthropic.Anthropic()

response = client.messages.create(
    model="claude-haiku-4-5",
    max_tokens=16000,
    thinking={"type": "enabled", "budget_tokens": 10000},
    messages=[{"role": "user", "content": "Split a $187 bill among 6 people with an 18% tip."}],
)

for block in response.content:
    match block.type:
        case "thinking":
            print(f"Thinking: {block.thinking}\n")
        case "text":
            print(f"Answer: {block.text}")
```

The 10,000 budget stays under `max_tokens` of 16,000, as required. This setting is deprecated, and Claude 4.7 and later models return a 400 error for it.